`agent_identity.wag` is the server setting for workload authorization grants (WAG) in self-hosted Claude Managed Agents. Grants are a beta feature through which the server obtains an OAuth access token for each agent. Releases numbered 0.17 or earlier don't have grants, and such a release can't start while `agent_identity.wag` is set. This matters when rolling back an upgrade to one of those versions.